**The email isn't labeled, but Claude can't open its attachment. What's going on?**

The attachment is checked separately. With sensitivity label blocking (beta, Enterprise plans), the Microsoft 365 connector refuses to open a Word, Excel, PowerPoint, or PDF attachment that has a blocked Microsoft Purview sensitivity label, even when the email itself isn't blocked. There is a second possible cause: password-protected PDFs and encrypted Office attachments are refused regardless of their label. So an attachment can be refused although its label isn't on your organization's list. See whether the file carries a blocked label, and whether it is a password-protected PDF or an encrypted Office file.